`us-east-1` is the recommended AWS region for an EFS customer-owned storage bucket and its KMS key (Enterprise Frontier Safeguards, in beta, on Amazon S3). The other supported choices are `us-east-2`, `us-west-2`, `eu-central-1`, `eu-west-1`, `ap-northeast-1`, and `ap-southeast-2`. Once a bucket has a region, you can't change it. The region sets where your cloud provider stores the bucket's objects and has no effect on where model inference runs or where Anthropic processes your data.